Using the Claude API's MCP connector from Java puts the request on the beta endpoint. The call path is `client.beta().messages()`, the request class is the beta `MessageCreateParams`, and the builder calls are `.addMcpServer(...)` plus `.addTool(BetaMcpToolset.builder().mcpServerName(...).build())`. The Java SDK's MCP classes, `BetaMcpToolset` and `BetaRequestMcpServerUrlDefinition`, share a package with that request class: `com.anthropic.models.beta.messages`. The non-beta `MessageCreateParams` is the wrong import for this request.